**Q: Finance question from a non-developer. Anthropic sales invoices our Console organization, and someone linked our Claude Team plan to it for the monthly API credits. Should I expect an outage or a charge once those are spent?**

Expect a charge. For an organization invoiced through Anthropic sales, Claude API usage that goes beyond the credits included with a Max, Ultra, or Team plan is billed as usual. On Team, those credits are a pooled balance of at most $500 USD a month.

The stoppage you may have heard about is what happens to an organization that pays with credits and has none left: its API requests halt until the next monthly credits arrive or someone purchases more. For you, usage past the included credits follows your normal billing.